**Bulk-onboarding Slack channels through the Claude Tag API and hitting 429s halfway. Whose limit is that, Anthropic's or Slack's?**

It can be either one. The Claude Tag API (beta, Claude Enterprise only) returns `429` when your organization goes over one of the API's rate limits, and also when Slack limits the channel lookup that a setup request performs. Since your job sends Set Up Slack Channel requests, both causes are possible.

The handling is identical for the two. Read the `retry-after` header on the response, which holds a number of seconds, pause for that long, and resend the request. There's no need to guess a delay when the response supplies one.